The Supplemental Anthropic Interviewer Privacy Policy is the document in which Anthropic gives further detail on its handling of Study Participation Data. That term means the information collected in sessions of Anthropic Interviewer, the research survey tool on Claude Free, Pro and Max: interview responses, any associated survey or study metadata, associated account data, and participation metadata such as timestamps and session identifiers.